**An apply died and left an Anthropic workspace that state doesn't track. How do I adopt it, and what if I ignore it?**

Ignore it, and the Anthropic Terraform provider's next apply can create a duplicate or fail. Adopt it through the normal import procedure. Add an `import` block with the object's import ID, whose format appears on the resource's Terraform Registry page:

```hcl
import {
  to = anthropic_workspace.research
  id = "wrkspc_01AbCdEf23GhIj"
}
```

Generate the resource block:

```bash
terraform plan -generate-config-out=generated.tf
```

Depending on the resource, the generated configuration lacks some values: secrets for write-only arguments (names ending in `_wo`), skill files, and sensitive URLs, which are left `null`. Add those in `generated.tf`. Then check with `terraform plan` and finish with `terraform apply`.